A press clippings service for small bands wants Claude to read written reviews and nothing else. During testing, a link to a media file came back from the Claude API's web fetch tool with the error code `unsupported_content_type`, and the developer concluded that no further screening was needed.

That error is not a dependable gate. It means the content type isn't supported, and the supported types are text, HTML, and PDF, but the set can expand without notice. A kind of file that is rejected now might be fetched later with no change to the service's code. The developer should handle the code when it appears in a `web_fetch_tool_result` block, for example by telling the band the link couldn't be read, and enforce the written-reviews rule in the application itself.